**My save failed and the only field I left blank was one labeled optional. Could that be it?** *Turning on Enterprise Frontier Safeguards, Claude Platform on AWS.*

If the blank field was **Safety Case and Transcript storage**, it could. That setting controls where Anthropic sends Transcripts and Safety Cases for your team to read, and Enterprise Frontier Safeguards (EFS, in beta) requires a bucket there whatever the Claude Console's label says. Leaving it empty might make the save fail, or might leave Anthropic Human Review (review of prompts and responses by a small Anthropic team) turned on.

Select your bucket under that setting. Two cases need your Anthropic account team: if the setting doesn't appear, contact them before you save, and if the Claude Console refuses your bucket, contact them before connecting a different one.